Engineers on an online auction platform follow a listing from upload to publication in their tracing dashboard. The step where Claude writes the item description shows up as an unexplained gap, and someone proposes wrapping each call in a hand-made timer.

The Anthropic Rust SDK (beta) can fill that gap through OpenTelemetry. A span is the record of one operation in a trace, and the SDK emits one for each request. This is opt-in, so the Cargo feature has to be turned on:

```bash
cargo add anthropic --features opentelemetry-0_33
```

The work is split between two parties. The auction application registers the OpenTelemetry tracer provider, and the SDK sends its per-request spans to that provider. For the setup, see the `telemetry` entry in the crate's docs.rs reference at https://docs.rs/anthropic.